**Self-check: joining the EFS platform program on Amazon Bedrock**

These exercises concern a company that serves Claude to its own customers through Amazon Bedrock and wants to offer them Enterprise Frontier Safeguards (EFS) as a platform.

**1. An engineer has AWS CLI 2.41, a role with `sts:GetWebIdentityToken`, and the `ant` CLI signed in as an Organization Admin. What is lacking?**
The AWS CLI must be 2.42.0 or later, and the role also needs `sts:TagGetWebIdentityToken`. The `ant` sign-in is correct. The company further needs permission to apply from its Anthropic and AWS account teams, plus an AWS account for customers' traffic that has no zero data retention and no EFS for the company's own traffic.

**2. How does Anthropic learn that the AWS account belongs to the applicant?**
AWS confirms it through outbound identity federation, which is turned on as the first step, ahead of starting the application:

```bash
aws iam enable-outbound-web-identity-federation
```

**3. The application is submitted. What shows approval?**
Anthropic reviews it, and approval shows up as the status `eligible` here:

```bash
aws bedrock get-trusted-access-program \
  --program-identifier anthropic-efs-platform \
  --region us-east-1
```

**4. Does `eligible` finish the job?**
No. The approved company first disables the `anthropic-efs` and `anthropic-edc` (Enterprise Data Controls) programs for the account, which could also end zero data retention on an account that has it. Then it enrolls the account:

```bash
aws bedrock put-trusted-access-program-account-enrollment \
  --program-identifier anthropic-efs-platform \
  --opt-in enabled \
  --region us-east-1
```

**5. Which programs are enabled on the account afterward?**
Of the three, only `anthropic-efs-platform` is enabled, while `anthropic-efs` and `anthropic-edc` remain disabled.